**Q: I maintain an MCP SDK. What's expected of me to support the looser tool schemas?**

SEP-2106, the Model Context Protocol (MCP) proposal created on 2026-01-06, asks SDKs to update their generated types to mirror the new schema: `unknown` for `structuredContent` (the tool's machine-readable result), and open-ended definitions for `inputSchema` and `outputSchema`.

Moving `structuredContent` from `{ [key: string]: unknown }` to `unknown` is source-breaking for typed consumers, since TypeScript will not allow property access on `unknown` without a narrowing guard. For that reason the proposal says SDK maintainers SHOULD do two more things. The first is to document the migration in the SDK's release notes. The second, where it is ergonomic, is to provide typed helpers, for example generics over a tool's `outputSchema`, so that users do not have to write those guards by hand.